A release script for a tide-chart app for sailors looks cluttered. Between every pair of `ant` commands, the developer has inserted a step that requests a new identity token from GitHub Actions and overwrites a file. The real work is short:

```bash
ant beta:organization:workspaces list
ant beta:organization:api-keys list
ant beta:organization:invites list
```

The clutter comes from authenticating with the federation environment variables, such as `ANTHROPIC_FEDERATION_RULE_ID` and `ANTHROPIC_IDENTITY_TOKEN_FILE`. Workload identity federation on Claude Platform trades a JWT for an access token, and by default a JWT with a `jti` claim, which GitHub Actions tokens have, is accepted once. Each `ant` command is a new process and so needs a fresh JWT. When a CI job runs several `ant` commands against the Admin API, a federation profile is the better choice. The profile saves the access token between commands, so a new single-use JWT is not needed for each one.